An IT administrator at a shipping firm is about to bring staff into the company's Claude workspace and wants to draft a heads-up message. He needs to know how people will find out that their individual work-email accounts are closing and how long they have to act.

Claude Enterprise handles the notice as part of a domain claim, the admin-initiated process that closes personal Claude accounts (Free, Pro, Max, or Ultra) on the company's email domain. Each affected user is told in two ways: by email and by an in-product notification. Both say that the account has been claimed and give a deadline for choosing what happens to the user's data.

That deadline falls at least 30 days from the date the admin initiates the claim. His message can promise a minimum of 30 days and point staff to the notice for the actual date.